The simulation brief of the Clinical Trial Forecast skill (anthropics/life-sciences) is the prompt that tells an agent what to produce when building the trial's Monte Carlo simulation. It lists five deliverables: `simulate.py`, `results.json`, `figures/*.png`, `sim_report.md` and `run_log.txt`. All of them go in the same directory as the parameter sheet `params.json`. The brief does not list the keys that `results.json` must contain; for those it points the agent to the separate sim_build instructions.